**Steward and Steward spend cap for a repository**

**Steward** and **Steward spend cap** are the two repository settings to fill in when first turning on PR Steward, the Claude feature that pushes fixes to GitHub pull requests. On the Claude Ship page in claude.ai's organization settings, click **Edit** beside the repository and set **Steward** to **Manual (@claude steward)**. Then click **Change** beside **Steward spend cap** and enter the cap in US dollars.